**Rebuilding our cluster and pointing the new install at the same PostgreSQL. What do I need to save from the old self-hosted Claude Managed Agents deployment?**

Save three things before you uninstall:

- The database password
- The encryption key
- Any earlier keys in `CMA_STORE__CREDENTIALS_ENCRYPTION_KEYS_RETIRING`

They're in the `cma-server-db` and `cma-server-keys` Secrets. The Kubernetes uninstall doesn't touch a database outside the `cma` and `cma-server` namespaces, but it deletes both namespaces with their Secrets, and you need these values to use that database again. Check your server values file too: with `earlierNames: true`, the two Secrets go by their earlier names, so look those up first. Session files are a separate matter, because the `/workspace` volumes are deleted as well, so copy any files you need.